The social-content-engine skill in Anthropic's Small Business plugin gives a simple rule on cadence, meaning how often a business posts: pick a rate the owner can actually sustain and hold it. Its argument is that "Three good posts a week beats fourteen mediocre ones followed by a three-month silence." The skill adds that this burst followed by silence is the pattern almost every owner arrives with.